Developers who attach a memory store to a Claude Managed Agents session do not have to tell the agent that the store is there. Memory stores, in public beta, keep text documents across sessions and are mounted into the container as directories. For each mount, the platform gives the agent four details: its name, its path, its access setting and any `instructions` supplied. The mechanism is a brief note injected automatically into the system prompt.